**Q: My team runs Couchbase, and a colleague mentioned there's a plugin for Claude. Before I add it, what can I actually do with it? Does it work with our own data?**

According to its listing in the Claude marketplace, the Couchbase plugin works against your own cluster. The listing names five things you can do with it: connect to a live Couchbase cluster, explore data, write and run SQL++ queries, optimize queries and GSI indexes, and design data models. It describes this work as "grounded in your real cluster via the Couchbase MCP server." That MCP server is the part of the plugin that connects to the cluster, and it ships alongside skills for data modeling, setup, natural-language querying and query optimization.